Halfway through linking his company's Atlassian Cloud site to Claude, a help desk manager faces three empty boxes. He isn't sure whose email belongs there, which web address to type, or where the secret he pastes will be sent.

This is the connect form of the Claude Tag **Jira & Confluence** connector. With **Use an API token** selected, he enters:

- the email address of the dedicated Atlassian account created for Claude
- the API token from Atlassian, created without scopes
- his own site's hostname, such as `your-domain.atlassian.net`

Claude sends the token only to that site. He clicks **Connect** to save the connector. If this is the first credential for the service added from the **Claude's connectors** tab, it is on in every workspace and channel as soon as he saves, so narrower reach needs attention beforehand.